**What does the note about data sources in a month-end-prep close packet actually look like?**

The month-end-prep skill in Anthropic's Small Business plugin gives this two-part example for the close packet it produces:

```
Reconciled: Xero (ledger: bills, invoices, and bank transactions), Shopify
(settlements), PayPal, Ramp (cards).
Not available: Stripe — auth expired Jul 24. Stripe activity is not included
in this close.
```

The "Reconciled:" line lists the systems used and gives roles in parentheses: Xero as the ledger, Shopify for settlements, Ramp for cards. The "Not available:" line covers a missing source. It names the source (Stripe), gives the reason (auth expired Jul 24), and states that the source's activity is not included in the close.